Late on a December evening, a backend engineer reads that Claude Sonnet 4.6 has been removed from Claude and Claude Code. Her company's ticket-sorting service calls that model through the API, and she begins planning an emergency migration.

That change doesn't require one. What Anthropic removed in December 2026 was the Sonnet 4.6 entry in the model selector in Claude (December 8, on Free, Pro, Max, and Ultra plans) and in the Claude Code model list (December 17, on Pro, Max, and Ultra plans). Claude Platform, the API her service uses, was not affected, and Sonnet 4.6 is still available there. Her personal Pro subscription lost the option in the Claude apps, while the API integration was left untouched by this removal.